Creating financial plans, reviewing the goals of a client and applying strategies from Strategic Advice Manager® (SAM) can be done inside Claude once Conquest is connected to it. The connection comes from an entry in the Claude marketplace, where the product is billed as Conquest's verifiable AI financial advice engine in Claude. That entry is named the Conquest MCP Server.